**System requirements for the TypeScript MCP weather server quickstart**

The TypeScript version of the Model Context Protocol (MCP) quickstart "Build an MCP server" walks through building a weather server that exposes two tools, `get_alerts` and `get_forecast`. It has two system requirements: Node.js 24 or higher, and the TypeScript MCP SDK at version 2.0.0 or higher. Readers are expected to be familiar with TypeScript and with LLMs like Claude. Node.js and npm can be downloaded from nodejs.org, and two commands verify the installation:

```bash
node --version
npm --version
```